**Anthropic Java SDK 0.1.0-alpha.7: request body changes**

Version 0.1.0-alpha.7 of the Anthropic Java SDK, dated 2025-01-14, loosened how request parameters could be set and read. It allowed passing null or an optional for nullable fields. It allowed setting arbitrary JSON for top-level body params. It also exposed getters for the `JsonField` of body params. All three were client features of the Java library.